**`version` on `skills.anthropic` and `skills.custom`**

In the Anthropic Terraform provider's `anthropic_beta_agent` resource, `version` is a String on both the `skills.anthropic` and `skills.custom` blocks that pins the skill to a version. If omitted, it defaults to latest. Removing it from the configuration keeps the current value, but editing or moving the list entry can reset it. The entry below omits `version`.

```terraform
skills = [{ anthropic = { skill_id = "xlsx" } }]
```